*I'm writing my first webhook handler for scheduled agents in Claude Managed Agents. When an event about a run arrives, must I list every run and guess which is the newest?*

The event identifies the run for you. A `deployment_run.*` webhook event includes the run's ID, which starts with `drun_`, at `data.deployment_run_id`. Put that value in the path of GetDeploymentRun:

```
GET /v1/deployment_runs/{deployment_run_id}
```

You get back that single record of one trigger attempt by a scheduled deployment, holding either the `session_id` it created or an `error.type`. Python developers call `client.beta.deployment_runs.retrieve`, and the TypeScript equivalent is `client.beta.deploymentRuns.retrieve`. Over raw HTTP, send `anthropic-beta: managed-agents-2026-04-01`, since Managed Agents is in beta.